**Claude apps gateway: config cleanup before a rollback**

Claude apps gateway reads its configuration from `gateway.yaml` at boot, and a prior binary can fail to boot when that file has a key added by a later release. Remove such keys before you roll back. A policy's `code` key is the exception: change it back to `cli` instead of deleting it. Be careful with the `groups` key on an upstream (a destination for model requests), because removing only that key leaves the upstream open to every developer.